A declined turn is a conversation turn whose streamed Claude response was stopped by a safety classifier in a streaming refusal. Its effect extends past that one request. For as long as the declined turn remains in the conversation history, later requests to the same model continue to come back as refusals.